The Pigment connector for Claude, used to analyze business data from a Pigment workspace, comes with three tools. Its Claude marketplace listing names them as follows:

- `GetApplications`
- `FindAiMetrics`
- `QueryData`

These three make up the full tool list shown on the listing for the connector.